**Screen share and gallery view support in the Zoom Meeting SDK for Web**

The zoom-meeting-sdk-web skill in the partner-built Zoom plugin lists platform support for screen sharing and gallery view in the Zoom Meeting SDK for Web. Sending a screen share works on Chrome, Firefox, Edge and Safari 17+, and does not work on iOS or Android. For Client View, the full-page integration, screen sharing on Safari requires Safari 17+ with macOS 14+. Gallery view works on Chrome, Firefox, Safari, Edge, iOS and Android, with the condition that Safari be version 17+ on macOS Sonoma.